**Meeting sponsor obligations under § 312.32(b) and (c)**

So that a drug sponsor may meet its obligations under § 312.32(b) and (c), event rates in a program's investigational and control groups should be compared without blinding whenever that is needed. This recommendation comes from the FDA's draft guidance on Investigational New Drug (IND) safety reporting, titled "Safety Assessment for IND Safety Reporting," which the Phase 2 and 3 protocol template of the clinical-trial-protocol skill in Anthropic's anthropics/healthcare repository quotes. The body that the guidance assigns these comparisons to is the safety assessment committee, a review group chosen by the sponsor.